Anyone who wants to create, manage and report on Pinterest Ads from inside Claude can find a plugin for that purpose in the Claude marketplace. The three tasks cover building new ads, looking after existing advertising and pulling reports, and the listing says each change is held until the user approves it. The plugin is called Pinterest Ads by Markifact.